This `spinnerTipsOverride` block in Claude Code user settings (v2.1.247 or later) adds two tips to the spinner rotation:

```json
{
  "spinnerTipsOverride": {
    "label": "Acme tip",
    "tips": [
      "Run /review before opening a PR",
      {
        "id": "gateway-errors",
        "text": "Seeing 5xx errors? Check the gateway status page first",
        "cooldownSessions": 5,
        "priority": 2
      }
    ]
  }
}
```

Both appear as `Acme tip: ...` in place of `Tip: ...`. The plain string has default values, so it can come up again in the very next session. After `gateway-errors` is shown, it stays away until five sessions later. When it and a priority-`0` tip, such as the string, have gone unshown equally long, `gateway-errors` goes first.